**Worked example: a payroll crunch in cash-flow-snapshot**

An owner using Anthropic's small-business plugin asks, "Will I make payroll next month?" The cash-flow-snapshot skill handles the question, and a payroll crunch flag is only possible if there is a sourced opening balance. Suppose this owner banks with Ramp. Ramp's business and treasury account balances then supply that figure, so the owner doesn't have to remember it. The skill also uses Ramp for card spend that hasn't hit the books yet, which it calls the most common reason a forecast is quietly optimistic.

Using the skill's own sample figures, the arithmetic runs as follows:

- The opening balance on April 1 is USD 31,000.
- Adding inflows and subtracting outflows puts low-band (pessimistic-end) cash on hand on April 14 at USD 19,200.
- Payroll of USD 22,000 hits April 15, so the shortfall risk is USD 2,800.

The chat summary opens with the title line Cash Flow Snapshot — <date range>, lists the connectors used, and gives the opening balance with its as-of date. Had no balance been available, that line would read "none on file — net change only". A table follows with 30-day, 60-day and 90-day net rows and Expected, Low and High columns, every amount carrying the business's currency code rather than a bare symbol. The payroll flag appears in a short bulleted list under "⚠ Risks flagged: <count>".

Because a payroll crunch was flagged, the skill has Claude offer `/plan-payroll`. It may add at most two other offers, such as `invoice-chase` to pull collections forward or `/close-month` so the next forecast runs on clean books, and it must not repeat one the owner declined this session.